**Q: "Identity provider" confuses me. For Claude's Workload Identity Federation, what is it identifying, and might I already have one?**

It identifies your workload, meaning the running code. For Workload Identity Federation (WIF), which lets code call the Claude API with short-lived tokens, an identity provider is a service that gives the workload a signed token stating what that workload is. Many platforms call these tokens OIDC tokens, so that's the term to look for on yours.

You likely have one if your code runs on GitHub Actions, AWS, Google Cloud, or Kubernetes, because all four issue such tokens. An organization admin must also set up WIF in the Claude Console, following the guide for your provider. Without such a token, use a Developer API key.